**Q: I'm new to this and writing my first call to change a Claude Tag Bundle credential. Where does my Anthropic API key go, and do I have to say what format the body is in?**

In Anthropic's example request for Update Bundle Credential, a beta endpoint of the Claude API, the key is sent as a bearer token in the `Authorization` header, and the body is declared as JSON:

```bash
-H 'Content-Type: application/json' \
-H "Authorization: Bearer $ANTHROPIC_API_KEY"
```

`$ANTHROPIC_API_KEY` stands for your API key. It authenticates your call to `api.anthropic.com` and is separate from the Bundle credential that you are changing, which is a secret for an outside service. The same example also sends `anthropic-version: 2026-10-21` and `anthropic-beta: experimental-claude-tag-2026-10-21`.